A project manager at a telehealth company has approval to add live, on-screen help to its registration forms and needs a plan to hand to the team. The Form Completion Assistant use case in the partner-built Zoom plugin for Claude ends with six next steps for adopting co-browsing, in which a support agent guides a customer through a form using the Zoom Cobrowse SDK.

1. Identify the high-abandon forms in the application.
2. Review the privacy requirements for the industry.
3. Set up an auth server using JWT authentication.
4. Integrate the customer SDK.
5. Train support agents on co-browsing and privacy controls.
6. Measure results and iterate based on analytics.

For steps 3 and 4, the use case points to its JWT Authentication and Customer Integration references. For step 6, it names abandonment rate, time to complete, error rate and customer satisfaction as key metrics.